Kofi, a data analyst, wrote a small Python program that adds up a CSV of receipts. His instructions for Claude point to it with a path from his own laptop's home directory, which means nothing to teammates who install his bundle.

In a Claude plugin skill, code goes in a `scripts/` folder next to `SKILL.md`, the skill's instruction file. `SKILL.md` refers to a script by its path under `${CLAUDE_SKILL_DIR}`, which each app resolves. Kofi saves this as `scripts/total.py`:

```python
import csv
import sys

with open(sys.argv[1], newline="") as f:
    total = sum(float(row["amount"]) for row in csv.DictReader(f))
print(f"{total:.2f}")
```

He then replaces the laptop path in `SKILL.md` with this line:

```
python3 ${CLAUDE_SKILL_DIR}/scripts/total.py receipts.csv
```

Mentioning the script there also tells Claude that the file exists and when to use it.